The **Custom** role type, shown for a member on the Members page in claude.ai, is the condition under which a custom role grants access to the Security posture page. Only members with that role type receive page access from a custom role. For a member with any other role type, for example **User** or **Admin**, custom roles contribute no access to the Security posture page.